**How to tell which questions a clinic intake will use**

The `/legal-clinic:client-intake` skill, part of the legal-clinic plugin in Anthropic's anthropics/claude-for-legal repository, can draw its interview questions from the clinic's configuration, a supervisor's guide or built-in defaults. A supervising professor can work out which applies by checking the following.

1. **Look at the clinic's configuration file.** The skill tells Claude to load this file first:

```
~/.claude/plugins/config/claude-for-legal/legal-clinic/CLAUDE.md
```

It holds the clinic's practice areas, intake templates (one per practice area if there are several), supervision style, jurisdiction and flag triggers. In Step 2 of the workflow, the template for the practice area comes from this file. The built-in question lists for immigration, housing, family and consumer matters serve only when no template is provided, and each of those lists closes with timeline urgency.

2. **Look for a practice-area guide.** A supervisor's guide lives at:

```
~/.claude/plugins/config/claude-for-legal/legal-clinic/guides/<practice-area>.md
```

Where one exists, Claude is told to use its intake questions, red flags and good-fit criteria instead of the generic defaults.

3. **Allow for a second check.** The guide's path contains the practice area. If the intake begins before the area is known, the skill has Claude re-check for the guide once routing has placed the client in an area.

4. **Read the end of the summary.** With no guide available, Claude is to run the generic intake and add this note at the end: "This was a generic intake — your supervisor can tailor the questions for your clinic type with `/legal-clinic:build-guide`." That line indicates that no guide was found for the area.